A managing partner at a regional accounting firm wants outside help getting her staff comfortable with AI, and she asks a colleague what kind of company actually does that work. One example comes from Anthropic's customer case study on Section. Section is a small professional services company based in North America, and it describes its business as AI workforce transformation. Its aim is to help both companies and individual workers become proficient, confident and effective with AI. According to the case study, Section does this work using Claude, Anthropic's AI model, through the Claude Platform. The partner now knows where Section operates, how large it is, and which AI product it relies on.